The Zoom plugin's Unreal lifecycle workflow guidance, in Anthropic's knowledge-work-plugins repository, describes how a Zoom Meeting SDK integration in Unreal begins. Plugin/wrapper initialization happens first, during Unreal project startup. After that the SDK itself is initialized and the auth sequence runs through the JWT/signature path. Only once those two steps are done does the integration move to the join/start flow, in which it joins or starts a meeting.